Registration, polling and surveys each have write APIs in Zoom. An app can add or delete a registrant, update a registrant's status, register people in a batch and update registration questions. It can create, update or delete a poll, or create polls in a batch, and it can update or delete a meeting survey. In the classic OAuth scopes reference shipped with the Zoom plugin for Claude, every one of these operations is associated with `meeting:write` (your meetings) and `meeting:write:admin` (all user meetings).